An e-learning company keeps several workspaces. One team set up Claude's access to a private course-grading service in its own workspace, and a second team plans to call that service with a key scoped to a different workspace.

The access is an MCP tunnel on Claude Platform (research preview), which links one workspace to private Model Context Protocol (MCP) servers. A Messages API request using the tunnel has to be made in the workspace where the tunnel was created. Any of four credentials is accepted:

- a CLI sign-in token for that workspace
- a Workload Identity Federation token for that workspace carrying the `workspace:inference` or `workspace:developer` scope
- a Developer API key scoped to that workspace
- a Developer API key scoped to the organization, sent with the `anthropic-workspace-id` header set to that workspace

The second team must swap its key for one of these.